Two students in a programming bootcamp submit nearly identical working scripts. Their instructor suspects that one questioned the AI's suggestions carefully while the other accepted everything, but the code looks the same. She has been asking students after class what they did, and their memories are vague.

Process-based assignments fit this problem. In Claude Academy's Teaching AI Fluency course, the lesson "Designing assignments for AI Fluency" explains that process-based assignments make invisible decision-making visible through documentation. It gives annotated chat logs and recorded narrations as examples. The bootcamp instructor could ask each student to submit their AI chat log with annotations on the decisions they made, or to record a narration of their work. With that documentation she can assess the decisions themselves, and the lesson's principle of pedagogical transparency calls for telling students clearly that the process is assessed.